**Q: My MCP server's event webhook got a 413 back. I assumed every failed delivery should be retried. Should this one be?**

It must not be retried. Under the MCP Events extension (SEP-3415, created 2026-10-05), a server MUST treat `413 Payload Too Large` as a non-retryable failure for that event.

The status relates to the extension's size guidance. Servers SHOULD keep webhook delivery bodies at or under 256 KiB. Receivers, and intermediaries such as gateways in front of them, MAY reject larger bodies with `413`. Rejection is permitted rather than required, so one receiver may accept an oversized body that another refuses. Keeping each body within 256 KiB avoids depending on that choice.